**A user just re-authorized and I'm holding a new access token and refresh token. Delete the old vault credential and start over?**

There's no need. Secret values on a Claude Managed Agents (beta) vault credential are updatable, so an `mcp_oauth` credential (OAuth tokens for an MCP server) can be rotated in place. With the Python SDK, pass the credential ID, the ID of its vault, and an `auth` object:

```python
client.beta.vaults.credentials.update(
    credential.id,
    vault_id=vault.id,
    auth={
        "type": "mcp_oauth",
        "access_token": "xoxp-new-...",
        "expires_at": "2099-12-31T23:59:59Z",
        "refresh": {"refresh_token": "xoxe-1-new-..."},
    },
)
```

Note that the refresh token sits inside the nested `refresh` object, while `access_token` and `expires_at` sit directly in `auth`. Structural fields such as `mcp_server_url`, `token_endpoint` and `client_id` can't be changed this way; those require archiving the credential and creating a new one.